The `workspaces` subresource of a Workload Identity Federation service account holds its explicit workspace memberships in the Claude Admin API. Use `GET` and `POST` on `/v1/organizations/service_accounts/{service_account_id}/workspaces`, and send `DELETE` to `/v1/organizations/service_accounts/{service_account_id}/workspaces/{workspace_id}`. Membership matters because federated tokens can act in a workspace only when their service account belongs to it. The organization's default workspace is the exception to explicit management: every service account is implicitly a member there.